# `CwdChangedHookInput` in the TypeScript Agent SDK

`CwdChangedHookInput` is the input type for the `CwdChanged` hook event in the TypeScript Agent SDK (`@anthropic-ai/claude-agent-sdk`), where cwd is short for current working directory. It combines `BaseHookInput` with the literal `hook_event_name: "CwdChanged"` and two strings, `old_cwd` and `new_cwd`. Neither string is optional in the type.

```typescript
type CwdChangedHookInput = BaseHookInput & {
  hook_event_name: "CwdChanged";
  old_cwd: string;
  new_cwd: string;
};
```